**Checking whether the sandbox is proxied or connecting directly**

Commands that the agent runs in a task in Claude Desktop on 3P (third-party inference) execute in a sandboxed shell, which connects directly if its copy of the PAC (proxy auto-configuration) script was not downloaded. That outcome is logged as `[VM:start] PAC fetch from … failed (…); guest connects directly`. A proxy key pinned at sandbox start is logged as `[VM:start] guest egress pinned to fixed proxy at …`, or with `PAC script at …`. Look for both in the app's logs directory, beside `main.log`, in `cowork_vm_node.log`.